**Can the spending limit be in euros?**

A Lisbon travel agency keeps its books in euros, and its developer, Duarte, wants the per-run limit on an itinerary-checking agent written in euros as well.

That is not possible today. A Managed Agents deployment, created through the Claude API's beta `POST /v1/deployments` endpoint, takes an optional `budget` that caps the spend of each session it creates. The field `max_list_cost.currency` is an uppercase ISO-4217 currency code, and `USD` is the only currency currently supported. The accepted set is closed, and it grows only when a new currency is priced. Duarte therefore picks a dollar figure and writes it in cents as a string:

```json
"budget": {
  "type": "limit",
  "max_list_cost": {"amount": "1000", "currency": "USD"}
}
```

This caps each session at $10.00 of list cost. Leaving `budget` out leaves sessions uncapped.